**Keeping Claude's thinking valid when a router uses a different vendor**

A router sends one turn to a model from another provider, and the next turn goes back to Claude Fable 5.1. You want Claude's thinking blocks from before the detour to remain usable under preserved thinking. Leave the existing messages as they are and append the outside model's turn after them. The content types for that appended turn are `text` and `tool_use`.